/compliance, as run by the prospect-intake skill in Anthropic's Claude for Financial Advisors plugin, writes two files for each document it reviews, named from that document's file. The Prospect Summary gets `prospect-summary-compliance-analysis.md` and `prospect-summary-compliance-redraft.md`. The What-to-Expect Memo gets `what-to-expect-compliance-analysis.md` and `what-to-expect-compliance-redraft.md`. The skill treats the review as not having happened, and the intake as not done, until both files exist for both documents. A clean review still writes a redraft, so "nothing needed changing" does not excuse a missing file.